**Background reading before a tabletop story game ships**

Before launching a text adventure whose narrator runs on Claude Fable 5, an indie game designer wants to read what Anthropic itself examined about the model's safety and what it decided about releasing it. So far she has only a folder of forum posts and secondhand summaries.

The document she is after is called a system card. It records the safety evaluations and the deployment decisions for the model, and it is published at https://www.anthropic.com/claude-fable-5-mythos-5-system-card.

As the address suggests, this one card covers two models: Claude Fable 5 and Claude Mythos 5. Claude Mythos 5 shares Claude Fable 5's specifications and pricing, but it is offered separately for defensive cybersecurity workflows and only to organizations verified through Anthropic's verification programs. Her game calls `claude-fable-5`, and the shared card is the right one for it.